**Q: We run Claude Code on Amazon Bedrock. Can we use the advisor? What about Google Cloud?**

Amazon Bedrock doesn't support it. The advisor, a deprecated tool that lets Claude consult a second model during a task, requires one of three providers: the Anthropic API, Claude Platform on AWS, or Claude Models on Google Cloud (Anthropic managed). The latter two need Claude Code v2.1.300 or later.

For Google Cloud, the answer depends on the offering: Claude Models on Google Cloud (Anthropic managed) works, while Google Cloud's Agent Platform does not. Microsoft Foundry is also unsupported. On Claude Platform on AWS and Claude Models on Google Cloud (Anthropic managed), the advisor turns off January 20, 2027 UTC with Claude Code v2.1.353 or later, unless you set `CLAUDE_CODE_ENABLE_DEPRECATED_ADVISOR=1` and restart.